Tom, an IT operations engineer, wrote a cleanup script that walks through a list of his organization's bot identities and adds an owner's name to each description. Most calls succeed, but three come back with HTTP status 400, and all three belong to bots that were retired last year.

Those three are archived service accounts. A service account is a named non-human identity within an organization, and the Claude API's Update Service Account endpoint (`POST /v1/organizations/service_accounts/{service_account_id}`) refuses to modify one that has been archived: the attempt returns 400. That holds for both mutable fields, `description` and `organization_role`.

Tom's fix is to drop the archived IDs from his list and send updates only for accounts that are not archived. The `ServiceAccount` object includes `archived_at` and `archived_by_actor_id` fields.